Dmitri, a QA tester, opens a colleague's new app in an ordinary web browser and sees only a red box saying "Not running inside Zoom client." He wants to know how to try it properly. The app was built from the Hello World Zoom App quick start in the Zoom plugin for Claude, whose final Marketplace step, Local Test, says to click the app's name in the Zoom client sidebar to open it.

The browser message is expected: the page's `init()` function calls `sdk.config()`, and when that fails outside Zoom it shows the error with an Install App link. Opened from the sidebar, the page displays its running context. During a meeting or webinar it also lists the meeting, the user, and a Share App button; otherwise it says, "Open this app during a meeting for full features." The ngrok tunnel and `npm run dev` come first.